A Deny-only IAM policy grants no permissions on its own. The Zero Data Retention (ZDR) feature lockdown for Claude Platform on AWS is such a policy: it denies `aws-external-anthropic:CreateBatchInference` and `aws-external-anthropic:CreateFile` on one workspace and allows nothing. Attach it alongside an Allow policy. One option is the AWS managed policy `AnthropicInferenceAccess`, the narrowest managed policy sufficient to run inference. Another is a custom single-workspace synchronous inference policy, which allows `CreateInference`, `CountTokens`, `GetModel`, `ListModels` and `GetWorkspace` on one workspace ARN.